An analyst at an outdoor clothing company has to tell his manager which operations a plugin exposes before the team adopts it for checking how the brand fares in AI assistants' answers. He opens the Claude Marketplace page for Notra, the plugin tagged "Track AI search visibility", and picks out the GEO tools, those with `geo` in their names:

```
create_geo_prompt
create_geo_scan
create_geo_sequence
approve_geo_content_brief
delete_geo_prompt
delete_geo_sequence
delete_geo_competitor
```

Going by the names, three of them create something: a prompt, a scan or a sequence. One approves a content brief. The remaining three delete a prompt, a sequence or a competitor. Notra's listing gives these tool names as a plain list, so the names themselves are what the analyst can report to his manager.